# Lab exercise: schedule an hourly monitor from the shell

This exercise creates a Claude Managed Agents scheduled deployment without an SDK. A scheduled deployment is a beta feature that starts a new agent session each time its cron schedule fires. You need an API key, an agent ID and an environment ID in shell variables.

**Step 1.** Send a `POST` to `https://api.anthropic.com/v1/deployments` with the four headers shown and a JSON body:

```bash
curl -fsSL https://api.anthropic.com/v1/deployments \
  -H "x-api-key: $ANTHROPIC_API_KEY" \
  -H "anthropic-version: 2026-10-21" \
  -H "anthropic-beta: managed-agents-2026-04-01" \
  -H "content-type: application/json" \
  -d @- <<EOF
{
  "name": "Hourly monitor",
  "agent": "$AGENT_ID",
  "environment_id": "$ENVIRONMENT_ID",
  "async_tools": {"type": "enabled"},
  "initial_events": [
    {"type": "user.message", "content": [{"type": "text", "text": "Run the hourly check."}]}
  ],
  "schedule": {
    "type": "cron",
    "expression": "0 * * * *",
    "timezone": "America/Los_Angeles"
  }
}
EOF
```

**Step 2.** Find the `id` in the response. Deployment IDs carry the `depl_` prefix. Locate `status` (for example `"active"`) and `paused_reason` as well.

**Step 3.** Open the returned `schedule`, which includes `last_run_at` and `upcoming_runs_at`. The latter holds the next fire times, and comparing them with your intent verifies the expression. For this job they should be one hour apart. Because execution is jittered to distribute load, an hourly deployment may fire up to 9 minutes after a listed time.

**Question.** Could you adapt the request to fire every ten seconds?

**Answer.** You could not. The `schedule` takes a cron `expression` and an IANA `timezone`, and its granularity stops at one minute.